`/first-week-plan`, the example HR skill from Claude Academy, delivers a new hire's plan as a doc and has an explicit limit on what else it does. A skill in Claude is a saved set of instructions for one task, and the last step of this one reads:

```
Create the plan as a doc. Do not send invitations or messages.
```

The limit comes from the message the team used to create the skill, which states that it should not send invitations or messages.